**Q: Pin everything to `high` effort, no helper model. How do the Claude models rank on repository tasks?**

Anthropic's internal agentic-coding benchmark (370 tasks, graded by each repository's tests) gives this order for models working alone at `high`:

1. Claude Fable 5.2: 93.5%
2. Claude Opus 5.5: 88.4%
3. Claude Fable 5.1, the released version: 85.7% (317 of 370 tasks, run October 7, 2026)
4. Claude Sonnet 5.5: 77.8%

Claude Opus 5.5 sits between the two Fable versions, so the family name alone does not predict the ranking. The sample sizes differ too: only the Claude Opus 5.5 figure used five attempts per task, and the other three used one.